**Why Claude Desktop asks before a built-in web search outside Auto mode**

An approval prompt before a built-in web search in Claude Desktop on third-party (3P), outside Auto mode, can appear even when no policy says `"ask"`. One cause is the user's own choice of **Needs approval**, found under **Plugins > Your plugins > Show all** on the **Permissions** tab of the server's page. The other is that standing approvals are off because `mcpPersistentAlwaysAllowEnabled` is `false`, a case in which the user can allow searches for the remainder of the task. Both prompts stop when the `websearch` entry's `toolPolicy` gives `web_search` the value `"allow"`.